**On-call runbook: credential and permission alerts from the Claude API**

Two Claude API statuses point at the credential and away from the request body. A 401 (`authentication_error`) means the API key is invalid or missing, for example because it was revoked or deleted. A 403 (`permission_error`) means the action is not allowed for this credential. Neither is retryable, so repeating the call will not clear the alert.

**Step 1: read the exception name in the log.** Anthropic's SDKs raise a typed exception, a class tied to one HTTP status, and the name depends on the language:

| SDK | 401 | 403 |
|---|---|---|
| Python, TypeScript, Ruby | `AuthenticationError` | `PermissionDeniedError` |
| PHP | `AuthenticationException` | `PermissionDeniedException` |
| Java | `UnauthorizedException` | `PermissionDeniedException` |
| C# | `AnthropicUnauthorizedException` | `AnthropicForbiddenException` |

A log search for "Authentication" misses Java and C# services, and a search for "PermissionDenied" misses C#. When no credential is set at all, the Python and TypeScript SDKs fail before sending, so those services have no 401 to catch.

**Step 2: find the handler in the code.** The classes are qualified differently: `anthropic.*` in Python, `Anthropic.*` in TypeScript, `com.anthropic.errors.*` in Java, `Anthropic::Errors::*` in Ruby and `Anthropic\Core\Exceptions\*` in PHP. Ruby and PHP keep them in a dedicated errors namespace, so a correct Ruby clause reads `rescue Anthropic::Errors::AuthenticationError`, and a clause that omits `Errors::` needs fixing.

**Step 3: check for a wider clause in C#.** Every 4xx exception in the C# SDK also inherits from `Anthropic4xxException`. A service that has no dedicated 401 or 403 clause may be handling both there, together with bad requests and not-found responses.